**Checking whether one response block is text**

*Inside a `foreach` over `response.Content` I want to skip everything that isn't text. What's the idiomatic test in the Claude API C# SDK?*

Call `block.TryPickText(out var text)`. Blocks in `response.Content` are unwrapped before their text is read, and this method tests one block and hands you the text block when it matches:

```csharp
foreach (var block in response.Content)
{
    if (!block.TryPickText(out var text)) continue;
    Console.WriteLine(text.Text);
}
```

The other way to unwrap is `.Value`, which gives the underlying block. With `System.Linq` imported, it filters the whole response down to `TextBlock` objects in one expression:

```csharp
var texts = response.Content.Select(b => b.Value).OfType<TextBlock>();
```

In both versions `response` is the result of awaiting `client.Messages.Create`.